**Q: Which characters can go in the part of an MCP `_meta` key after the slash? Can it begin with an underscore?**

It can't begin with one. In the Model Context Protocol (MCP) 2026-07-28 schema, a key in a `_meta` metadata field is made of an optional prefix ending in `/` and a name. Unless the name is empty, its first and last characters MUST be alphanumeric, meaning `[a-z0-9A-Z]`.

Inside the name you have more freedom: alphanumeric characters, hyphens (`-`), underscores (`_`) and dots (`.`) are all permitted. With the prefix `com.example/`, a name like `build_id` or `trace.v2` is valid, whereas `_build` and `trace.` are not, because each has a non-alphanumeric character at one end. Unlike a prefix label, a name is allowed to start with a digit.